A sales assistant on `claude-fable-5-1` reaches a CRM server and a calendar server through the MCP connector, and also has a `draft_email` function of its own. When a deal closes, the developer wants to drop the entire calendar server, one CRM action and the email function, without listing every calendar tool by hand.

Mid-conversation tool changes in the Messages API (beta; header `inline-tools-2026-09-15` or `mid-conversation-tool-changes-2026-07-01`, by platform) support all three cases. Each `tool_removal` or `tool_addition` block has a `tool` field that, unless the message defines a tool, holds one reference:

- **A whole MCP toolset**, such as the calendar server: `mcp_toolset_reference`, with `server_name`.
- **One MCP connector tool**, such as the CRM action: `mcp_tool_reference`, with `server_name` and `name`.
- **A tool declared in `tools`**: `{"type": "tool_reference", "name": "draft_email"}`.

The blocks sit in the `content` array of a `role: "system"` message.